Sorting files for a Claude Code plugin skill, a QA analyst ends up with two piles: sample configurations that teammates will adapt, and small checking tools that simply need to run. The skill-development skill in Anthropic's plugin-dev plugin gives each pile its own directory.

The examples/ directory holds working code examples that users can copy and adapt directly: complete, runnable scripts, configuration files, template files, and real-world usage examples.

The scripts/ directory holds utility scripts: validation tools, testing helpers, parsing utilities, and automation scripts. These should be executable and documented.

Both directories can contain runnable code, so purpose separates them. The analyst's sample configurations go in examples/ because they are meant for copying. Her checking tools are validation tools and go in scripts/, where she makes each one executable and documents it.